The `endpoint` event is the first event on the Server-Sent Events (SSE) stream of a server running the deprecated Model Context Protocol (MCP) HTTP+SSE transport (2024-11-05). Under revision 2026-07-28, a client supporting older servers looks for it by issuing a GET to the server URL after its initial POST fails with `400 Bad Request`, `404 Not Found` or `405 Method Not Allowed` and the body is not a recognized modern JSON-RPC error. Modern servers return such errors for unsupported version, unknown method or header-validation failure. Once `endpoint` arrives, the client should use HTTP+SSE for all subsequent communication.